# Code review: two MCP auth extensions confused

A pull request adds constants for a nightly job that connects to a Model Context Protocol (MCP) server with nobody at the keyboard. The Python under review:

```python
# Extension for the unattended nightly job
NIGHTLY_JOB_EXTENSION = "io.modelcontextprotocol/enterprise-managed-authorization"
```

**Comment 1: the identifier names the other extension.** Enterprise-Managed Authorization provides centralized access control via an enterprise identity provider (IdP). The job's need is machine-to-machine auth without interactive user login, and that is the purpose of OAuth Client Credentials. Suggested replacement:

```python
# Machine-to-machine auth, no interactive user login
CLIENT_CREDENTIALS = "io.modelcontextprotocol/oauth-client-credentials"

# Centralized access control via enterprise IdP
ENTERPRISE_AUTH = "io.modelcontextprotocol/enterprise-managed-authorization"
```

**Comment 2: library support is uneven.** The description names four candidate libraries. The community-maintained MCP Extension Support Matrix marks the MCP Go SDK and Strands Agents as having only partial support for OAuth Client Credentials, so confirm that the parts the job needs are implemented. The partial marks on the other candidates concern different extensions: Microsoft Agent Framework is partial for Skills over MCP and for Tasks, and the MCP Swift SDK is partial for MCP Apps. The MCP TypeScript SDK's "via `ext-apps`" entry likewise refers to MCP Apps, the inline HTML interface extension.

**Comment 3: verify current status.** Support for both auth extensions is tracked separately from the core MCP authorization features. Check each extension's specification and the `ext-auth` repository (`modelcontextprotocol/ext-auth`) for the latest implementation status before merging.